**CLAUDE.md in anthropic-sdk-typescript**

The CLAUDE.md file of anthropics/anthropic-sdk-typescript gives contributors, human or AI, context on how the repository is put together and on what reviews most often come back to. The repository's code generator writes all of it except one part, headed "This repository's own rules". That part holds the rules about the repository's hand-written code. A change anywhere else in the file belongs in the generator.